# A conversation with finance before adopting Linked billing

A product lead and a finance manager talked through Linked billing on Claude Platform before anyone opened the Claude Console.

**Finance:** What changes for our budget?

**Product:** Customers pay for the Claude usage in our product through their own Claude organization. For that to work, we register the product once as an OAuth app in the Console, and no customer can link until the setup is done.

**Finance:** We had considered moving our API spend to a cloud marketplace.

**Product:** That would rule the feature out. An organization billed through a cloud marketplace can't bill customers this way. We have to pay Anthropic directly, and both prepaid credits and invoiced billing qualify.

**Finance:** Who does the setup, and does that person accept anything for us?

**Product:** Every step requires the Admin role in our Claude organization. While creating the app, the admin selects the checkbox **I accept Linked Billing Terms on behalf of** our organization, which refers to the Linked Billing Beta Terms. The client authentication and **API authentication** screens come next. Each offers **Skip for now**, so the app can be created before engineering has those settings, and its page keeps warning about what to set up next.

**Finance:** You said beta. How firm is it?

**Product:** Claude Platform OAuth, which the app is built on, is a Beta Service. That means prerelease software provided under our agreement with Anthropic, such as the Commercial Terms of Service, together with the Service Specific Terms. Endpoints, parameters and behavior can change during the beta, and it might not be suitable for production use.

**Finance:** Then we stay on invoiced billing and read those terms first.